Before a release, a developer on a travel-journal app searches the Ruby codebase for the setting that picks the Claude API version, hoping to switch it to `2026-10-21`. Nothing in the app's configuration mentions a version at all.

The version comes with the gem. Every request to the Claude API uses an API version, and the Anthropic Ruby SDK sends its requests with the one that was current when the SDK's major version was released. Upgrading the `anthropic` gem to a new major version is how an application moves to a newer API version.

Version 2.0.0 of the Ruby SDK is the first to use `2026-10-21`. The developer's task is to check which gem version the app has installed and, if it is below 2.0.0, upgrade to the 2.x major version. Minor and patch updates within an older major version keep that major version's API version.